A high school history teacher reads the AI chat logs his students submit with their essays. Nearly every log is one line long: "Write three causes of the First World War." The answers are generic, and no student ever replies to them.

The idea he needs is the Description-Discernment loop, taught in Claude Academy's Teaching AI Fluency course. The loop turns AI interaction from commands into conversations. Students move beyond single prompts to sustained exchanges, and over those exchanges they build shared context and understanding with the AI. For his class, that means a student keeps talking after the first answer: she explains the argument she is developing, reacts to what comes back, and builds on it. The course calls the result a cognitive environment, a working context in which the human and the AI work together effectively.